**Policies and roles for the self-hosted Agent Proxy's AWS identity**

The AWS identity that Claude Code's self-hosted Agent Proxy uses to sign sessions' calls should not receive administrator-level policies, such as `AdministratorAccess`, or CloudFormation actions. It should not have `iam:PassRole` on these roles:

- the proxy's own role
- the orchestrator's role
- any role that can read the proxy's secrets
- any role that can read a proxy, runner, or orchestrator disk

The identity should also be unable to assume any of those roles, or to change code that runs under them.